`vouch-adversary` is the claim verifier in Vouch, a plugin in the Claude plugin marketplace. It takes a list of claim objects and verifies them against one or more verification modes: `source`, `contradiction`, `cross_reference` and `temporal`. What it returns is the same claim list, now with verdicts, `confidence_delta` and quotes attached.